**Using Claude Code in VS Code. A colleague says I have to turn on the bypass-permissions setting before auto mode shows up in the mode picker. I'd rather not. Is it required?**

Your colleague is describing older behavior. In Claude Code 2.1.154, released on May 28, 2026, auto mode in VS Code stopped requiring the bypass-permissions setting in order to appear in the mode picker. On that version or later, you can leave that setting alone as far as seeing auto mode in the picker is concerned. The same release added a dismissable notice on the VS Code new-session screen that explained auto mode the first time it was active, so you may see that message when you begin using it.